Claude Design users can communicate a layout with a photographed sketch instead of a written description. Nate Parrott, a product designer at Anthropic, gives this advice under the heading "Sketch what you can't describe" in his July 24, 2026 article on the beta product. It applies when someone has a layout in their head and no words for it: they draw it on paper and upload a photo of the drawing.